`anthropic_org_id` and `project_id` tell the `anthropic_cms` Terraform module which Anthropic organization and which bucket project it serves, for Enterprise Frontier Safeguards (EFS, beta) on Claude models on Google Cloud (Google managed). The organization ID is at platform.claude.com/settings/organization. Save `main.tf` beside the `module` folder, with one `buckets` entry per region used:

```hcl
module "anthropic_cms" {
  source           = "./module/cms-setup"
  project_id       = "BUCKET_PROJECT_ID"
  anthropic_org_id = "YOUR_ANTHROPIC_ORGANIZATION_ID"
  contents         = "records_transcripts_cases"

  buckets = {
    us = {
      name           = "YOUR_BUCKET_US"
      location       = "us-west3"
      endpoint_group = "us"
    }
  }
}

output "anthropic_enrollment" { value = module.anthropic_cms.enrollment }
```

Keep `contents` so you can review possible misuse. The bucket then holds records (encrypted copies of prompts and responses), Safety Cases, and readable text copies of flagged prompts and responses.